**Parent org owner here. What changes for the organizations under us on the day I enable the Compliance API?**

Activity recording starts for every linked organization, meaning each workload organization beneath your Claude Enterprise parent organization.

One group already has history: linked Claude Console organizations that accepted the Enterprise Frontier Safeguards and Enterprise Data Controls terms. The Compliance API turned on for them at acceptance and has been recording their activity since. After you enable it at the parent level, a key for the parent organization can read those organizations' activities, including the ones recorded before you turned it on. To read the Activity Feed across the parent and its linked organizations, that key needs the `read:compliance_activities` scope.